`ant apply`, the `ant` CLI command that creates an agent from a Markdown file, prints a warning when its target is a self-hosted Claude Managed Agents server. For example:

```bash
ant apply --yes quickstart-agent.md
```

The output begins by saying that the command `could not determine the organization and workspace`, together with a `404` error. After that, the command creates the agent. On a server of your own, this warning is expected.